**Q: `Source: url` and `Title: heading` are fine in my Go search result struct, but `Content: passage` won't compile. `passage` is an ordinary string. What type does that field want?**

It wants a slice of text blocks. On `anthropic.SearchResultBlockParam`, the Anthropic Go SDK's struct for a Claude API `search_result` block, `Source` and `Title` are strings, while `Content` is `[]anthropic.TextBlockParam`. Put your string in the `Text` field of an element:

```go
Content: []anthropic.TextBlockParam{{Text: passage}},
```

With a literal passage, the same field reads:

```go
Content: []anthropic.TextBlockParam{{Text: "Send the API key in the Authorization header."}},
```

The doubled braces are ordinary Go syntax. The outer pair opens the slice, and the inner pair is one `anthropic.TextBlockParam` value whose `Text` holds the retrieved passage.